**Placement of the per-message effort system message**

The per-message effort `system` message (Claude API, beta) changes the effort level for later turns. It belongs after everything already sent in the conversation, and it should stay at that position in subsequent requests. On models with preserved thinking, three edits invalidate the thinking blocks that follow the message: inserting it earlier, moving it, or removing it. How the API handles such blocks falls under the `prefix_mismatch_behavior` setting.